The rollout note at a surveying firm was already written: "Approved today, so the change is live in the report-drafting tool." That tool comes from a vendor and runs on Claude, and the firm applied to Anthropic at the vendor's request.

The note is premature. The firm is after the data retention exemption, under which Covered Models (the models that require data retention) run under the vendor's Legacy zero data retention, or Legacy ZDR. Anthropic's approval doesn't switch it on. It takes effect when the vendor moves the firm's requests.

The developer has two messages to send: one telling the vendor about the approval, and one asking when the move is done. There are no terms to accept. The exemption applies only if the vendor has Legacy ZDR and has completed its own steps with Anthropic, and it doesn't cover Cyber Verification Program requests.